An oversized `limit`, a date that cannot be parsed, and an unsupported activity type all fail alike in the Claude Platform Compliance API, with a 400 `invalid_request_error`. The first yields `limit: Input should be less than or equal to 1000`, where the number is that endpoint's maximum. A bad `created_at.*` or `updated_at.*` value yields text like `created_at.gte: Input should be a valid datetime or date, invalid character in year`. The third yields `activity_types[].0: Input is not one of the permitted values.` In each, the parameter name (plus array position) precedes the broken constraint.